# Questions and answers: what does the Airwallex Developer MCP server cover?

**Which stages of development does it address?**
According to its listing in the Claude marketplace, the Airwallex Developer Model Context Protocol (MCP) server supports the developer lifecycle, starting at knowledge search and running through troubleshooting, simulations and go-live testing.

**Which tools deal with documentation?**
Two of them do: `search_public_docs` and `read_integration_best_practices`. By name, these are the closest match to the knowledge search stage.

**Are there tools for simulations?**
Yes, there are also two of these. `simulate_transfer_result` is named for the result of a transfer, and `simulate_create_deposit` is named for the creation of a deposit.

**How many tools are there altogether?**
The server lists 12. The two documentation tools and two simulation tools make four, and the other eight are:

- `create_transfer`
- `list_transfers`
- `list_beneficiaries`
- `get_fx_quote`
- `list_global_accounts`
- `get_balances`
- `create_payment_link`
- `list_payment_links`

**What subjects do those eight names cover?**
They refer to transfers, beneficiaries, FX (foreign exchange) quotes, global accounts, balances and payment links. Transfers and payment links each appear twice among the eight, once with `create_` and once with `list_`, while the other four subjects appear once each.

**Is any tool named for troubleshooting or go-live testing?**
No. Both stages appear in the listing's description of lifecycle support, but none of the 12 tool names contains either term.